Screenshots from a colleague show a healthcare card in the Claude Console, but a developer on a speech therapy practice app sees no such card when she signs in.

That is the **HIPAA compliance** card, where HIPAA readiness is enabled for Claude Models on Google Cloud (Anthropic managed). She works through the requirements:

* She opens the Claude Console with the `roles/claude.admin` role.
* The organization has no zero data retention (ZDR) arrangement.
* The organization has active negotiated pricing with Anthropic. After pricing takes effect, the card can take a day or more to appear.

If a requirement isn't met, or the card remains missing, she contacts her Anthropic account representative or the Anthropic sales team at `https://claude.com/contact-sales`. When the card shows up she pauses before acting, since HIPAA readiness is permanent and an administrator can't disable it later.